**Q: What happens if I hand a grand jury subpoena to `/subpoena-triage`?**

The skill escalates it. In the litigation-legal plugin of Anthropic's claude-for-legal repository, grand jury subpoenas are outside the scope of the subpoena-triage skill. It first classifies the document as third-party-docs, third-party-depo, party, CID or grand-jury. When the classification is grand jury, Claude is instructed to stop, flag the matter for escalation according to `~/.claude/plugins/config/claude-for-legal/litigation-legal/CLAUDE.md`, and not proceed with the standard triage. The other four types continue through the workflow of scope, burden and privilege analysis.